**Q: I've been using Terraform for years and want to wire up an output showing whether an Anthropic agent vault has been archived. I figured there's a true/false flag for that, right? And what do the dates look like?**

There is no boolean flag in the schema. In the Anthropic Terraform provider (public beta), the `anthropic_beta_vault` data source retrieves a vault that stores credentials for agents to use during sessions. Its read-only `archived_at` attribute is a String that tells when the vault was archived, and it is null if the vault is not archived. A null comparison gives you the yes-or-no answer:

```hcl
data "anthropic_beta_vault" "example" {
  vault_id = var.vault_id
}

output "vault_is_archived" {
  value = data.anthropic_beta_vault.example.archived_at != null
}
```

The read-only `created_at` and `updated_at` attributes are String timestamps in RFC 3339 format.